An open-source maintainer keeps several git working copies going at once through Claude Code, one for a bug fix and another for a feature. She wants to move between them without ending her session, and she wants to clear away the finished ones with ordinary git commands.

Claude Code 2.1.157 changed how it handles worktrees on both points. `EnterWorktree` gained the ability to switch between Claude-managed worktrees mid-session, so she can go from the bug fix to the feature within one conversation.

The release also began leaving Claude-managed worktrees unlocked when the agent finishes. The stated purpose was to let git's own commands clean them up:

```bash
git worktree remove
git worktree prune
```